In the Anthropic Python SDK's `MIGRATION.md`, each breaking change between 0.x and 1.x comes with before/after code: one sample in the old form and one in the new form. The same guide gives the command for upgrading the SDK package. A developer working through it therefore finds both how to rewrite affected Claude API code and how to install the new major version. It is kept in the `anthropics/anthropic-sdk-python` repository on GitHub.